**Q: We're about to move onto CockroachDB and I'm new to all of it. Does the CockroachDB plugin for Claude Code have anything for getting started and migrating?**

It does. Onboarding and migrations is one of the 9 operational domains covered by the 22+ structured skills that ship with the CockroachDB plugin. The plugin's marketplace listing names three topics for this domain: MOLT fetch, replicator and verify. Since the plugin connects Claude Code directly to your clusters, you can also use its three core MCP tools (execute SQL, list schemas and list tables) in the same coding session to look at database structure and run queries.